A contract-drafting tool is about to try `claude-opus-5-6`, and its developer wants to know which shared ceiling the new traffic will draw on. His current approach guesses from the model name by trimming the version suffix and comparing it with group labels.

The Rate Limits API answers this directly. On entries of type `model_group`, the `models` field lists every model ID and alias that counts against that group's limits. An entry can cover models that its label doesn't name: a group labeled `Claude Opus 5.5` can list both `claude-opus-5-5` and `claude-opus-5-6`. In the Python SDK, with Admin API credentials:

```python
client = anthropic.Anthropic()

for entry in client.organization.rate_limits.list():
    if entry.models and "claude-opus-5-6" in entry.models:
        print(entry.limits)
```

The `entry.models` check matters because `models` is `null` for other group types.